**Q: Three pull request actions for my Claude API coding assistant: create, review, merge. Three tools or one?**

One. Related operations such as `create_pr`, `review_pr` and `merge_pr` are better grouped into a single tool whose `action` parameter picks the operation. Fewer, more capable tools reduce selection ambiguity and make the tool surface easier for Claude to navigate. The relevant part of the merged tool's schema could be:

```json
"input_schema": {
  "type": "object",
  "properties": {
    "action": {
      "type": "string",
      "enum": ["create", "review", "merge"],
      "description": "Which pull request operation to perform"
    }
  },
  "required": ["action"]
}
```

Use the tool's `description` to explain what each `action` value does and when it applies.